The settings screen that Kofi built for his school district's tutoring agents sends null for any unticked box. An administrator unticked the box for agent-written programs, saved, and the capability was still switched on.

Null doesn't mean "off" in a `multiagent_20261001` configuration for Claude Managed Agents (beta, header `anthropic-beta: managed-agents-2026-04-01`). A key sent as null takes its default, both on create with `POST /v1/agents` and on update. The `workflows` member, which lets the agent start runs that follow a plan it writes, defaults to enabled, so `"workflows": null` enables workflows. Kofi's form must send the disabled object explicitly:

```json
"multiagent": {
  "type": "multiagent_20261001",
  "workflows": {"type": "disabled"}
}
```

The same logic applies to the other two members. A null `subagents` is enabled, while a null `advisor` ends up disabled because that is its default.